**The `*.run.app` URL and Claude apps gateway sign-in**

The `*.run.app` URL that Cloud Run assigns resolves to a public address by default, and the private-network check on Claude apps gateway's `/login` rejects public addresses. Developers therefore need a hostname that resolves privately. Two topologies supply one: an internal Application Load Balancer, or internal-only ingress backed by private DNS. Cloud Run sets up neither. Verify sign-in after the gateway is serving on a private hostname, and before then use the Cloud Run logs to confirm the container booted.